**I changed Claude Tag's instructions and added a plugin, but it's acting the same in the Slack thread I've had open all morning. Is something broken?**

Probably not. A running Claude Tag thread keeps the skills, plugins, and custom instructions it started with, so your edits won't show up there. Connections (Claude Tag's own sign-ins to tools) and domain rules work differently: they apply on every request. A connection added partway through a thread does work in that thread, provided you name the service. To see the real effect of any configuration change, start a new top-level thread in Slack and test from there.